**If we create tags in Claude Enterprise, only Owners can see what they're called, correct?**

No. With Project tags, everyone in your organization can see tag names and values. Project tags is the feature for eligible Claude Enterprise organizations that lets people label projects, chats, and sessions with a code the organization already uses. If you tag work with a charge code or a client-matter number, that value is visible to all members of the organization. Owners do have a distinct role: an Owner selects Create tag to get the feature started and can let people tag chats and sessions outside projects. Seeing tag names and values is open to everyone in the organization.